**Will retrying fix the "bound to a different conversation" error on the Claude API?**

*I'm new to this. I wrapped my Claude Fable 5.2 call in a retry loop with backoff, and every attempt fails the same way. My token count call fails too. Should I wait longer?*

Waiting won't help. This 400 comes from the history-editing check: a thinking block in your request was produced before the system prompt, tool list or an earlier message changed. The cause is in the request body, so an identical body fails every time. The `count_tokens` failure is also expected, because that call can return the same 400. Change the request before resending. Either remove the affected thinking blocks, or set `thinking.block_binding.prefix_mismatch_behavior` to `"drop_block"` under the beta `thinking-binding-controls-2026-08-01`.